Giving field sales reps more time to sell, by taking busy work off their hands, is the purpose Badger Maps states for the AI features on its platform. Teams select which features to turn on according to how they work, and the examples given run from routes built by AI to CRM updates made automatically. Badger Maps calls this added layer Badger AI, and describes it in the Badger Maps (Standard) entry of the Claude marketplace on claude.com.